**Interview question with a model answer: caching for a slow research agent**

*Prompt to the candidate.* An agent on the Claude API uses Claude Fable 5.2 with tools and thinking, the reasoning Claude does before answering. Some steps think for longer than five minutes. Explain what stays in context, when it gets cached, and which cache duration fits.

*Model answer.* Retention comes first. Claude Fable 5.2 keeps thinking blocks from all earlier turns by default. It shares that default with Claude Fable 5.1 and 5; Claude Mythos 5.2, 5.1, 5 and Mythos Preview; Claude Opus 5.6, 5.5, 5, 4.8, 4.7, 4.6 and 4.5; Claude Sonnet 5.6, 5.5, 5 and 4.6; and Claude Haiku 5.5. Because the blocks stay, the prompt cache can hit across the whole conversation, at the expense of more context window use.

Timing comes second. In a tool loop, the history is cached when the agent sends the request that contains the tool results, and the thinking blocks in that history are cached with it.

Duration comes last. A task with long thinking can outlast the 5-minute cache, so the next request may find nothing to hit. The 1-hour cache duration keeps hits across such tasks and is the one to pick for this agent.

*Signs of a weak answer.* The candidate assumes that every Haiku version behaves alike, although Claude Haiku 5.5 keeps all earlier turns and Claude Haiku 4.5 keeps only the turn in progress. Or the candidate leaves the cache at five minutes without comparing that to the length of the agent's steps.